Inbound support, outbound qualification and complex multi-step tasks mark out the range of use cases that Vapi and Claude are uniquely suited for, according to a webinar page on claude.com. These use cases form one of four learning topics in a conversation between speakers from Anthropic and Vapi about real-time voice and frontier intelligence. That on-demand webinar is "Voice and Intelligence: Building the Human Interface for Customer Experience".